**Preventing Claude Desktop on 3P from updating itself**

Update checks are on by default in Claude Desktop on third-party (3P), and the auto-update connection carries both queries to Anthropic's update feed and the downloads of new builds. An administrator ends that traffic by setting `disableAutoUpdates` to `true` in managed configuration. For Linux devices the key is only half of the work, since Anthropic's apt repository also has to be kept off each device.